A developer at a drone-mapping firm points a delete request at a survey team's Slack channel where Claude still answers questions, and the request is refused. He suspects a bad ID, but the ID is correct.

The refusal is most likely a safeguard. The Claude Tag API, a beta for Claude Enterprise organizations only, usually declines to remove a channel while Claude is on, which protects channels that are in use. His fix is to change the channel's settings so that `enabled` (C# and Go: `Enabled`) is `false` before removing it.

Organizations with a restricted compliance configuration, such as zero data retention, are the exception. They can't change that setting, so the only preparation in this step is finding the channel's `slch_` ID, and the removal works even though Claude is on. Either way, removal is permanent.